Your Safety Case Responses can be read by Anthropic in your bucket, but Anthropic's identities have no ability to write or modify them. Safety Cases are readable to Anthropic too, whereas Transcripts (prompt and response copies written for your team) are closed to those identities. This split applies to customer-owned storage in the Enterprise Frontier Safeguards beta on both Google Cloud Storage and Amazon S3. On Amazon S3, the read access goes through the review role.